**Q: Added my entry after an auto mode denial in Claude Code. Now what?**

Ask Claude to retry. Whether you added a trusted destination to `autoMode.environment` or described a routine action in `autoMode.allow`, the retry is what makes auto mode's classifier check the call again, this time with the context you supplied.

An `autoMode.allow` entry belongs in settings that the classifier reads, usually `~/.claude/settings.json`, and the `allow` list needs `"$defaults"` if you want to keep the built-in rules. If you added a destination because of repeated denials, you can also run `claude auto-mode config` to confirm that the change took effect.